**`diagnostics` and `between_tools` in Anthropic Python SDK 1.9.0**

`diagnostics` is the cache diagnostics field on `Message` and `MessageCreateParams`, and version 1.9.0 (2026-09-28) of the Anthropic Python SDK made cache diagnostics generally available (GA). `between_tools` is a thinking type that the same version added. For tools, 1.9.0 added an option to run tool calls while the reply streams.